An order desk supervisor looks at an export in which sales lines appear as negative numbers. He worries that customer quantities will subtract from each other in a report, and he also wants to trace each figure back to what the system originally recorded.

In the claude-for-manufacturing plugin (repository anthropics/claude-plugins-official), the consolidated dataset contract sets the shape of the joined workbook that data-dependent skills read. On `sales_orders` rows and fulfilment rows, `qty` is a positive quantity. When a system signs those lines negative, the value is read as its absolute value and the row is flagged `sign_convention`, one of the named integrity-check failures carried in the `integrity_flags` column.

The original figure is kept. The column `qty_verbatim`, a number or null, holds the quantity as the originating system signed it wherever `sign_convention` changed it, so the supervisor can compare the two.